A workplace technology manager at a media company has staff asking for Claude as an app on their computers. The company already has an AWS account, and she would like the app's requests to run through it.

Claude Desktop on Amazon Bedrock is built that way. Employees work in the Claude desktop app, which includes Chat, Claude Cowork and Claude Code, and their requests run through Amazon Bedrock in the company's own AWS account. Anthropic lists it among the ways to build with Claude and AWS. A second employee option, Claude Enterprise in AWS Marketplace, offers the same three tools in a single seat with enterprise admin controls. For this manager the deciding detail is the path requests take, and Claude Desktop on Amazon Bedrock is the one described as using her company's account.